**`/effort` on Claude Fable 5.1 and the prompt cache**

`/effort` changes the effort level in a Claude Code session. Claude Code 2.1.260 (September 3, 2026) improved it for Claude Fable 5.1 (`claude-fable-5-1`): changing effort in the middle of a session no longer invalidated the prompt cache. The improvement was reported for Claude Fable 5.1 specifically, with no other model named.